**Q: My team is connecting @claude to BigQuery through the bigquery plugin. Which operations does the plugin treat as dangerous, and what is Claude supposed to do before running them?**

The API reference in the plugin's bigquery-api skill, in Anthropic's `claude-tag-plugins` repository, flags two kinds of operation as irreversible. The first is a `DELETE` call on a dataset, table, routine or model. The second is `WRITE_TRUNCATE`, one of the values of the `writeDisposition` setting in a job's configuration.

Before issuing any of these, the reference tells Claude to confirm the fully-qualified target. It also tells Claude to prefer a `dryRun` or a `SELECT` first, ahead of the destructive call itself.